A firmware team has a Claude agent that reviews driver code thoroughly, but the helpers it hands pieces to are single calls with no way to open a file. Anthropic's orchestration mode example in Python, where a `Workflow` tool fans subtasks out to parallel subagents, treats each helper as a full agent. The function `run_subagent` gives every subtask its own small nested loop with two tools: bash for inspecting files and a custom `report_findings` tool for delivering results. Helpers also run at the main loop's effort level, because both read one constant.

```python
MODEL = "claude-opus-5-6"
EFFORT = "xhigh"
BASH_TOOL = {"type": "bash_20250124", "name": "bash"}

# in each subagent request:
#   output_config={"effort": EFFORT},
#   tools=[BASH_TOOL, REPORT_TOOL],
```

`REPORT_TOOL` is the definition of `report_findings`. Effort set at the top level of a request needs no beta header. The example's bash handler has no sandbox, so commands run with the launching process's permissions.